**Q: I've been browsing around for consultancies that work with Claude and keep seeing the word "Select" next to some of them. What is that, and could you give me a few examples?**

Select is one of the three tiers in the Service partners directory of the Claude marketplace, which lists certified experts that organizations can bring in to roll out Claude. The other two tiers are Global Premier and Preferred. Select partners shown on the page include 10Clouds Financial Institutions, 10K Advisors, 28Stone Consulting, 3Pillar Global, A.Team and Accedia, whose entry appears under the name "Accedia (Partner)".